**Q: I switched terminals and the little symbol Claude Code used to put at the start of my tab title is gone. Bug?**

Probably intended. That symbol is a status glyph, which Claude Code places in front of the tab title in terminals that can't show a session's state themselves. If your new terminal reports support for the OSC 7501 Program Status Protocol, Claude Code drops the glyph, because the terminal now displays on its own whether the session is working, waiting on you, or done. The information has moved to wherever your terminal presents it, and the terminal's documentation says where that is. Status reporting over OSC 7501 needs Claude Code v2.1.295 or later.